Someone who wants to see the summarization evaluation results in Anthropic's Claude Cookbook can work from a run that was already recorded. That run compared Claude 3.5 Sonnet with Claude 3 Haiku, both older models, using Promptfoo, an open source LLM evaluation toolkit. In the guide "Summarization with Claude", dated August 7, 2024, the Python notebook loads those saved results with pandas through the call `pd.read_csv`, and the checked-in file it reads is `data/results.csv`.

```python
df = pd.read_csv("data/results.csv")
```